**How to move the Python tool runner to server-side compaction**

In 0.x releases of the `anthropic` Python SDK, `client.beta.messages.tool_runner()` could compact the conversation on the client through a `compaction_control` argument. SDK 1.x removes that argument. Compaction now runs on the server and is requested through `context_management` under a beta flag.

1. Find the old call and note its `context_token_threshold`.

```python
runner = client.beta.messages.tool_runner(..., compaction_control={"enabled": True, "context_token_threshold": 100_000})
```

2. Delete `compaction_control`, add the beta `compact-2026-01-12`, and declare an edit of type `compact_20260112`. The edit's `trigger` is the input-token count that sets off compaction, and the old threshold becomes its `value`.

```python
runner = client.beta.messages.tool_runner(
    ...,
    betas=["compact-2026-01-12"],
    context_management={"edits": [{"type": "compact_20260112", "trigger": {"type": "input_tokens", "value": 100_000}}]},
)
```

3. Compare the threshold with the API's floor of 50,000 input tokens. A value of 100,000 carries over unchanged. A value of 30,000 is under the floor and has to become 50,000, a change worth mentioning to whoever owns the code, since the configured trigger is now higher than before.

4. Inspect any loop that surrounds the runner. If your code assembles the `messages` list itself, it has to append each response's entire `message.content`. That content can hold compaction blocks, and they must be kept with the rest. A loop that copies only the text out of a response drops them and needs to be corrected.

The two identifiers are spelled differently: the beta name uses hyphens (`compact-2026-01-12`), while the edit type uses an underscore (`compact_20260112`).